**Q: CSS for making a Zoom iframe fit phones as well as desktops?**

The Web SDK Embedding guide in the partner-built Zoom plugin for Claude, from Anthropic's knowledge-work-plugins repository, wraps the iframe in a `<div class="zoom-container">` and styles it this way:

```css
.zoom-container {
  position: relative;
  width: 100%;
  max-width: 1280px;
  margin: 0 auto;
}

.zoom-container iframe {
  width: 100%;
  height: 100vh;
  max-height: 720px;
  border: none;
}

@media (max-width: 768px) {
  .zoom-container iframe {
    height: calc(100vh - 60px); /* Account for mobile browser chrome */
  }
}
```

The container is centered and capped at 1280px wide. Inside it, the iframe takes 100% width and 100vh height, up to a 720px maximum. On screens up to 768px wide, the height becomes `calc(100vh - 60px)` to account for mobile browser chrome.